**Organization spend limits in the Anthropic Go SDK**

The Anthropic Go SDK (anthropic-sdk-go) groups its spend limit calls under the beta service `client.Beta.Organization.SpendLimits`. The service has four methods of its own: `Get`, `List`, `Delete` and `Set`. Neither `New` nor `Update` is among them, so `Set` is the method that writes a limit.

`Set` takes a context and an `anthropic.BetaOrganizationSpendLimitSetParams` value, sends POST /v1/organizations/spend_limits, and returns `(*anthropic.BetaSpendLimit, error)`.

Reading comes in two forms. With a limit's ID in hand, `Get(ctx, spendLimitID)` requests GET /v1/organizations/spend_limits/{spend_limit_id} and yields one `*anthropic.BetaSpendLimit`. Without an ID, `List(ctx, params)` accepts `anthropic.BetaOrganizationSpendLimitListParams`, requests GET /v1/organizations/spend_limits, and yields a `*pagination.PageCursor[anthropic.BetaSpendLimit]`, the SDK's paginated result type holding spend limits.

Removal uses the same ID path with a different HTTP verb. `Delete(ctx, spendLimitID)` sends DELETE /v1/organizations/spend_limits/{spend_limit_id}, and its result has a type of its own, `*anthropic.BetaOrganizationSpendLimitDeleteResponse`. Both `Get` and `Delete` take only the context and the ID string, with no params struct.

A nested service, `SpendLimits.Effective`, lists effective spend limits. Its `List(ctx, query)` method takes `anthropic.BetaOrganizationSpendLimitEffectiveListParams` and calls GET /v1/organizations/spend_limits/effective. The element type differs from that of the ordinary list: the page is a `*pagination.PageCursor[anthropic.BetaSpendSummary]`, so a variable typed as a page of `BetaSpendLimit` cannot hold it.

In this example, `client` is a configured SDK client and the params variables have the types named above:

```go
limit, err := client.Beta.Organization.SpendLimits.Set(ctx, setParams)                      // *anthropic.BetaSpendLimit
limits, err := client.Beta.Organization.SpendLimits.List(ctx, listParams)                   // page of BetaSpendLimit
effective, err := client.Beta.Organization.SpendLimits.Effective.List(ctx, effectiveQuery) // page of BetaSpendSummary
```